A developer of a grant-finding service has Claude click through funder websites. After a click, her code attaches an extra kind of content block that it uses elsewhere in the product, and the request comes back rejected.

Results for the browser use tool (`browser_toolset_20260801`) on the Claude API have a short list of allowed contents. A `tool_result` answering one of the toolset's member tools accepts only three block types: `text`, `image` and `browser_state`, the structured block that reports tabs and changes such as downloads. Any other type causes an `invalid_request_error` before Claude runs. She removes the extra block and keeps to allowed types:

```json
{
  "type": "tool_result",
  "tool_use_id": "toolu_01EgTXj1FjE2FCTt2zNFWLao",
  "toolset_name": "browser",
  "content": [
    { "type": "text", "text": "Clicked element ref_5." },
    {
      "type": "browser_state",
      "tabs": [
        { "tab_id": "tab-1", "title": "Documentation", "url": "https://example.com/docs", "active": true }
      ]
    }
  ]
}
```